**`BetaIPAllowlistAdminAccess`**

`BetaIPAllowlistAdminAccess` is a type in the Claude API's beta IP Allowlist reference, listed under the heading Beta IP Allowlist Admin Access. It is defined as one of two other types:

```
BetaIPAllowlistAdminAccess = BetaIPAllowlistAdminAccessAnyAddress or BetaIPAllowlistAdminAccessListedAddressesOnly
```

A value of this type is therefore either a `BetaIPAllowlistAdminAccessAnyAddress` or a `BetaIPAllowlistAdminAccessListedAddressesOnly`. The reference that defines it covers the `/v1/organizations/ip_allowlist` endpoints, which read and replace an organization's list of IP ranges.